**Troubleshooting: misreadings of the Field monitor deployment in Claude Managed Agents**

The Field monitor quickstart for Claude Managed Agents is scheduled by `deployment-weekly-field-digest.yaml`, a deployment named `Weekly field digest`. These are three ways to misread it.

**"The spending cap is $500."** It is $5. A Managed Agents budget amount is expressed in cents, so the quoted string `"500"` means five dollars:

```yaml
budget:
  type: limit
  max_list_cost:
    currency: USD
    amount: "500"
```

**"It should have started at 9:00 in my city."** The expression `"0 9 * * 1"` under `schedule` (with `type: cron`) means Mondays at 9:00, and the adjacent `timezone: America/Los_Angeles` fixes whose clock applies. A team in another time zone has to convert from Los Angeles time to know when the weekly run starts.

**"I can't find the agent's prompt in this file."** The deployment points to other files instead of holding their contents:

```yaml
name: Weekly field digest
agent: "./agent.md"
environment_id: "./environment.yaml"
vault_ids: []
```

The agent is defined in `./agent.md`, the environment reference is `./environment.yaml`, and the quickstart leaves `vault_ids` as an empty list. The only wording the deployment supplies itself is the message that opens each run:

```yaml
initial_events:
  - type: user.message
    content:
      - type: text
        text: |-
          Run your scan for the past 7 days and write this week's digest.
```

Note the nesting when editing this part. `initial_events` is a list of events, the event has `type: user.message`, and its `content` is another list whose item is a block with `type: text`.